**Our favorite tricky test case failed when I reduced Claude's effort. Veto the change?**

Not on that evidence. At reduced effort, the set of failing eval cases changes between runs, so the same case may pass next time while a different one fails. One case's result can't justify rejecting the lower setting, and a pass couldn't have justified accepting it either. In a cost-reduction search for a Claude app, effort cuts are decided by aggregate non-inferiority: repeat the eval multiple times at the lower effort and check that overall quality is no worse than at your current setting. Accept or reject the change on that aggregate.